A company that buys self-storage facilities keeps its discounted cash flow (DCF) method in a directory on one developer's laptop. He wonders where in a Messages API request the directory path goes.

The path belongs in an upload call. A custom Agent Skill, a folder with `SKILL.md` plus supporting files, takes two steps on the Claude API: create it, then refer to it by the returned ID, which looks like `skill_01AbCdEfGhIjKlMnOpQrStUv`. In the Python SDK:

```python
from anthropic.lib import files_from_dir

client = anthropic.Anthropic()

dcf_skill = client.skills.create(
    files=files_from_dir("/path/to/dcf_skill"),
)

response = client.messages.create(
    model="claude-opus-5-6",
    max_tokens=4096,
    container={
        "skills": [
            {"type": "custom", "skill_id": dcf_skill.id, "version": "latest"},
        ]
    },
    messages=[{"role": "user", "content": "Value this storage facility"}],
    tools=[{"type": "code_execution_20250825", "name": "code_execution"}],
)
```

The `skill_id` of the `"type": "custom"` entry is the create response's ID. The code execution tool is required.